**The eval in Claude API latency work**

An eval, the test that measures an application's results on its own tasks, is required for every kind of Claude API latency change. No kind skips it: request and display settings such as caching and streaming are checked, just as loop and output changes and tradeoffs are. The eval also settles disagreements. Where general advice points one way and a specific latency method points another, state the conflict openly and let the eval result decide.